After a self-hosted worker is hard-killed in Claude Managed Agents (beta), two consequences follow for memory stores. First, edits the worker had not yet synced are gone, because teardown never ran. Second, there may be manual cleanup, depending on the host. A disposable sandbox that handles one session can simply be discarded. A host that keeps running across sessions needs the abandoned store directory in `/mnt/memory/` deleted before another session attaches that store.